"Where in the chart values do our own containers go?" The question comes from a new hire at a pet-food subscription company, whose inventory server reaches Claude through an MCP tunnel in Claude Enterprise, installed with Helm. Both tunnel images were rebuilt to trust the certificate authority (CA) of the company's TLS-intercepting forward proxy.

Each image has its own key in `values.yaml`: `gateway.image` for `tunnel-gateway`, and `tunnel.client.image` for `tunnel-client`. Under each key go a `repository` and a `digest`. These belong inside the `gateway` and `tunnel` keys that the file already has.

```yaml
gateway:
  image:
    repository: registry.example.corp/tunnel-gateway
    digest: <digest>
tunnel:
  client:
    image:
      repository: registry.example.corp/tunnel-client
      digest: <digest>
```

Only an image that was rebuilt for the forward proxy needs pointing this way. To confirm the edit, the new hire renders the chart and looks for the company's digests on the images.